At a logistics company, a developer has a working script that reviews members and plugins in Claude Enterprise using an Enterprise Admin API key with the `read:org_audit` scope. Finance asks for two more columns: each member's spend limit and the organization's cost report. The developer assumes the audit permission reads everything, but the new data is outside its reach.

`read:org_audit` covers read access to Admin API user management, the Compliance API, the Plugins API, the Connectors API (in beta) and the IP allowlist (in beta). Other APIs are not included, among them the Spend Limits API and the analytics APIs. The script needs those APIs' own scopes: `read:spend_limits` reads the spend limit that applies to each member, and `read:analytics` reads cost and usage reports. A single key can hold scopes from several APIs, so all three can sit on the same key.